**Q: I just cloned anthropics/oncall-kit. If I open Claude in it, will it start poking at my monitoring tools straight away?**

No. Anthropic's On-Call Kit has no install-time triggers, and that is by design: nothing runs, probes or connects until you give an explicit yes. When Claude opens its first session in a fresh clone, meaning one where the generated `STACK.md` file does not exist yet, it introduces itself, lays out the five setup phases (Discover, Mine, Interview, Validate and Install), and offers to begin. You can decline or wait. Because Claude walks you through the phases at that point, you also don't need to memorize the install steps beforehand.